**Claude Models on Google Cloud (Anthropic managed) compared with similar options**

Claude Models on Google Cloud (Anthropic managed) is one inference option for Claude Desktop on 3P (third-party inference), and it is separate from two others that are easy to confuse with it. Google Cloud's Agent Platform, formerly Vertex AI, is managed by Google. The Claude API bought directly from Anthropic is a third case. Each of those two has a deployment path of its own, so the setup for the Anthropic managed service is not the one to follow for them.